# Worked example: following one metric through a metrics review

This example traces a single metric through the metrics-review skill of Anthropic's Product Management plugin. The numbers are hypothetical: suppose a metric stands at 900 this period, stood at 1,000 in the previous period, and has a target of 1,100.

**Analysis.** The skill has Claude examine each key metric on five points. The current value is 900. The trend against the previous period is down, and Claude notes the timeframe. Compared with the target, the metric falls short. Rate of change asks whether the decline is accelerating or decelerating. The anomaly check looks for sudden changes, spikes or drops.

**Scorecard row.** The Metric Scorecard is a table built for quick scanning, and its Status column takes one of three values: On track, At risk or Miss.

| Metric | Current | Previous | Change | Target | Status |
|---|---|---|---|---|---|
| Example metric | 900 | 1,000 | -10% | 1,100 | Miss |

**Trend Analysis entry.** For a metric worth discussing, the review states what happened and how significant the change is. It then gives the likely reason, attributed from known events, correlated metrics and segment analysis, and says whether the movement is a one-time event or a sustained trend.

**Recommended Actions.** The skill names four types of next step. An investigation digs deeper into a concerning trend such as this decline. An experiment tests a hypothesis about what could improve the metric. An alert monitors the metric more closely. An investment doubles down on what is working.